To route Claude security findings to the right people, a developer at an electric-scooter rental company wrote a two-way branch, good or bad. Values soon appeared that fit neither side.

Security posture in claude.ai rates controls, which are recommended settings or practices, and the Compliance API endpoint gives one of four results in `rating`. An attestation is a person's recorded statement about a control.

- `passed`: meets the recommended value, or a Completed or Accepted risk attestation is in effect.
- `failed`: misses the recommended value or is attested `control_failed`.
- `not_attested`: a manual control, one that a person decides, with no attestation in effect.
- `descriptive`: unrated even when attested; covers information-only controls and controls that do not apply or could not be read.

The router needs four branches. In the response, an automatic control attested Completed while its check fails is `failed`.